A sheet-music engraving service uses Claude to batch-convert scores. One afternoon a converter prints "Overwrite existing file?" and waits, and every later job piles up behind it.

The service runs the Claude API's bash tool (`bash_20250124`), a client tool: Claude names a command, and the application runs it in one long-lived bash process. A pipe to a live process never signals end-of-file, so the session echoes a unique marker, the sentinel line, after each command to show where the output ends. A command that never completes, such as one waiting for input, never lets that line arrive, and the session stays blocked forever.

The fix is a deadline on every command. Once it passes, the application stops the shell together with everything the command started, restarts the session, and sends Claude a `tool_result` with `is_error` set to `true`.